**What math-olympiad Takes from Aletheia and What It Leaves**

The math-olympiad skill, published in Anthropic's claude-plugins-official repository, uses Aletheia's PDFs as its model of a polished proof. Its file presentation_prompts.md states the premise this way: "Aletheia's PDFs are beautiful; raw IMO output is not." The borrowing is selective.

| Area | Adopted | Rejected |
|---|---|---|
| LaTeX setup | Aletheia's environments | Its ornament: no `tcolorbox`, no custom colors |
| Citations | Precise references, such as (Jacquet–Piatetski-Shapiro–Shalika, 1981) | "by a well-known theorem" |
| Strength of constructions | A condition that suffices | A double exponential that is not needed |

The last row comes from a criticism of Aletheia itself. According to the file, the Erdős paper called Aletheia's output "somewhat overkill" for taking a double exponential when a weaker condition on f would suffice. The skill's presentation pass, a rewrite of a verified proof by a fresh agent, is meant to remove such overkill.

The skill's LaTeX template defines theorem, lemma, claim, proposition and definition environments plus an unnumbered remark. It uses `\documentclass[11pt]{article}`, sets 1.25in margins through `geometry`, and loads `amsmath`, `amssymb`, `amsthm`, `mathtools`, `enumitem` with `shortlabels`, and `hyperref`.

Besides precise citation, three style conventions are lifted from the Aletheia samples:

- The equation a step produces goes in display math, while the algebra that gets there stays inline.
- A proof by contradiction states its false assumption plainly ("Suppose, for contradiction, that…") and announces the collision plainly ("We are led to the contradiction $0 > 0$.").
- An integer bound earns the ceiling at no cost: from $d \ge n/k$ with $d \in \mathbb{Z}$, write $d \ge \lceil n/k \rceil$.